**Our support lead wants to be able to mark things up during a co-browsing session. I think the Zoom Cobrowse SDK has more than a plain pen, including a highlighter and something temporary. Am I remembering that right?**

Yes. The annotation tools in the Zoom Cobrowse SDK include drawing, highlighting, a vanishing pen, a rectangle and a color picker. That list comes from the SDK overview in the zoom-cobrowse-sdk skill, which belongs to the partner-built Zoom plugin in Anthropic's knowledge-work-plugins repository. The same skill links to a separate Annotation Tools guide at `examples/annotations.md`, which it describes as covering drawing, highlighting and pointer tools.